**Q: Checking that I've read this correctly: the lbo-model skill bans green cell shading, yet green text is still fine?**

Yes, those are two separate systems that work together. For cell fills, the lbo-model skill in Anthropic's anthropics/financial-services repository keeps to three blues, one grey and white, with no greens, yellows, reds or multiple accents. If the leveraged buyout template uses its own colors, Claude follows the template instead. Font colors are a different convention: blue, black, purple and green distinguish inputs, formulas and links, with green marking links to other tabs. For input cells, the blue font is the signal and the fill, light grey or white, is secondary.